`additionalContext` and `sessionTitle` can appear together in the JSON that a Claude Code SessionStart hook returns. The first adds a string to Claude's context before the first prompt, and the second names the session when the hook's `source` input is `"startup"`, `"resume"`, or `"fork"`. Both sit in `hookSpecificOutput`:

```json
{
  "hookSpecificOutput": {
    "hookEventName": "SessionStart",
    "additionalContext": "Current branch: feat/auth-refactor\nUncommitted changes: src/auth.ts, src/login.tsx\nActive issue: #4211 Migrate to OAuth2",
    "sessionTitle": "auth-refactor"
  }
}
```